Only Fable models, specifically Claude Fable 5, Claude Fable 5.1 and Claude Fable 5.2, appear for one of the two AWS routes to Enterprise Frontier Safeguards (EFS) for customer traffic, the beta that lets a company offer EFS to customers it serves with Claude. A company planning to use an Opus, Sonnet or Haiku model there will find none in the Messages API support list. The platform with this three-model list is Amazon Bedrock (bedrock-runtime).